A developer who maintains a code-migration tool for game studios is writing a proposal. His pipeline tries each migration cheaply, then repeats the ones that fail tests with Claude working harder. He plans to pitch it as an accuracy improvement.

The better pitch is the saving. His pipeline varies the Claude API's effort parameter, which governs how much thinking, tool calling, and self-verification the model does. For Claude Opus 5.5 on a SWE-bench Pro subset, `low` with failures re-run at `high` solved about 97% of tasks for about $0.17 USD each, against 95.3% for $0.29 USD with everything at `high`. Most of that small lift comes simply from having a second attempt. Re-running the failures of one `high` run at `high` scores about the same, for more money. His proposal should therefore compare cost per task and treat the higher pass rate as a side effect of retrying.